**Different mobile app access for different roles in Claude**

Some organizations want access from the Claude mobile apps to vary from one custom role to another. Claude Enterprise plans support this, because the control over mobile app access can be configured separately for every custom role. The control in question is the Mobile app restriction setting, which determines whether members can reach their organization through the mobile apps.